Time limits for client-answered calls are yours to set in a Claude Managed Agents session with async tools (beta, header `managed-agents-2026-04-01`). Give each call that your code answers its own limit. Ending a call may not be the last you hear of that tool, since the agent might call it again afterward. Write the tool so that a repeated call is safe.